To judge how jumpy his eval is, the maker of a Claude-based aquarium-care assistant eyeballs two runs and calls the gap between them "the noise". He also plans to run each case five times someday, though his baseline ran each case twice.

The `/claude-api hillclimb` workflow, which tunes an app in rounds against a fixed eval, defines this quantity precisely. The noise floor is the half-width of a paired-difference confidence interval, computed on the target metric chosen for the climb, at the current n × R. Here n is the number of cases and R is the number of reps (repeat runs per case). The figure comes from the baseline at the rep count it really ran with. With 40 cases run twice, that means n = 40 and R = 2, not the hoped-for five. If the goal is lower latency rather than higher quality, latency is the metric to measure.